An operations director asks Claude to source around a vendor whose seals failed inspection. During the work it turns out that no other vendor is qualified to make that seal. She might expect this to appear as a small note at the bottom of the quote package.

The `supplier-escape-to-alternate-source` skill in the Claude for Manufacturing plugin tells Claude to flag it loudly when only one qualified supplier exists. In the skill's words, "That is the finding, and it is usually more urgent than the package it appeared in." If a part has exactly one qualified supplier and that supplier has a quality problem, production stops. Qualifying an alternate takes weeks to months, and the chain does not shorten that. The Supply Chain page lists the candidate suppliers with any single-source risk flagged.